Controlling the form of a reply from Claude Mythos Preview, or from a Claude 4.6 or later model, cannot be done by prefilling the last assistant message, because those models do not support prefill. Drop that trailing assistant message and let the Claude API conversation end on a user turn. The desired shape can then be described in system prompt instructions, requested through structured outputs if the model supports them, or set with `output_config.format`.